**Do I have to base64-encode every image myself before sending it to Claude from Rust?**

No. Base64 is only one of four inputs that the Anthropic Rust SDK (in beta) accepts for images and documents. The others are raw bytes, a URL, and a file that you have already uploaded.

```rust
let chart = tokio::fs::read("chart.png").await?;
let from_bytes = ImageBlockParam::from_bytes(chart, Base64ImageSourceMediaType::Png);
let from_url = ImageBlockParam::from_url("https://example.com/photo.jpg");
let from_base64 = ImageBlockParam::from_base64("iVBORw0KGgo=", Base64ImageSourceMediaType::Png);
let from_file = DocumentBlockParam::from_file_id("file_abc123");
```

For a PNG on disk, read it and pass the bytes to `from_bytes()`. That constructor and `from_base64()` both take a media type, here `Base64ImageSourceMediaType::Png`. In contrast, `from_url()` takes just the address, and `DocumentBlockParam::from_file_id()` takes just the uploaded file's ID.